Claude tool use fits the pattern of a typed interface, and integrating it on the Claude API takes three steps: define the schema, handle the callback, return a result. Seen this way, the model behaves less like a text generator and more like a function that the application calls. One thing differs from a classical API. The caller on the other side is a language model, and it picks which function to call based on the conversation.